**Q: I assumed OpenShell approves harmless policy proposals automatically out of the box. Is that right?**

No. According to NVIDIA OpenShell's policy advisor guide (v0.1.2), auto-approval of policy proposals is opt-in. It is controlled by the `proposal_approval_mode` setting, and when nothing is set the default is `"manual"`, which sends proposals to human review. Reviewers can turn it on at gateway scope, which applies fleet-wide, or at sandbox scope for one named sandbox:

```
openshell settings set --global proposal_approval_mode auto
openshell settings set <name> proposal_approval_mode auto
```

The first command sets gateway scope and the second sets sandbox scope. When both scopes have a value, the gateway scope wins.